**`evaluation` on `agent.mcp_tool_use`**

`evaluation` names the resolved permission policy behind `evaluated_permission` on an `agent.mcp_tool_use` event, which Claude Managed Agents (beta) emits when the agent invokes an MCP server's tool. The field is absent only when the server refused the call before any policy applied, for example because the named tool is not enabled in the session. Such a refusal has `evaluated_permission` `deny`. An event recorded before the field existed reads as the arm its `evaluated_permission` implies: `always_allow` for `allow`, `always_ask` for `ask`.